**Since one-value types are constants in the SDKs for Claude API version 2026-10-21, can I strip `type` out of my Ruby hashes and PHP arrays?**

No, keep it there. Removing the single-member enums doesn't affect requests written as PHP arrays or Ruby hashes, and they still need their `type`. The new defaults help when you build model objects, such as with `with()` in PHP or `.new` in Ruby.

This Ruby call sends an event to a beta Managed Agents session. Both the event and its content block carry a `type`:

```ruby
client.beta.sessions.events.send_(
  session.id,
  events: [{type: "user.message", content: [{type: "text", text: "Hello Claude!"}]}]
)
```